The Quo listing in the Claude marketplace says that Claude can search, analyze, and summarize conversations from the Quo business phone system in order to surface insights. It gives three sample questions: "Why are we losing deals?", "What do customers love about our service?" and "What complaints show up most often?"